# Questions and answers: values you can't write in `marketplace.json`

`marketplace.json` defines a Claude Code plugin marketplace, and `claude plugin validate` checks it, reporting each finding as an Error or a Warning.

**Can I mark an entry's source type as `unsupported`?**
No. `unsupported` is a parse-time placeholder in Claude Code, and authors can't use it. An entry that does gets an Error on `plugins[i].source`.

**How do I state a Claude Code version range for a plugin?**
Give the entry an `engines` object:

```json
{
  "name": "release-notes",
  "source": "./plugins/release-notes",
  "engines": { "claude-code": ">=2.1.0" }
}
```

The two possible mistakes have different levels. When `engines` isn't an object, you get a Warning. When `engines.claude-code` isn't a version range, you get the Error `Must be a version range such as ">=2.1.0"; got "<value>". It will be ignored at load time.` Either way, Claude Code disregards the invalid value when loading.

**Can an entry's `hooks` be a path to a file or an array?**
Neither form is supported yet in a marketplace entry. The validator reports a Warning on `plugins[i].hooks`, and the finding counts as an Error when the message says the plugin won't load.

**What may a `renames` value be?**
There are three options: the name of an entry in `plugins[]`, a key that is itself in `renames`, or `null`. If the chain can't be resolved, the Error reads `chain does not resolve (<reason>) — target must be a name in plugins[], a key in renames, or null`. A target that isn't a valid plugin name produces a separate Error.

**Does a clean result guarantee that installation works?**
No. Errors such as a failure to fetch a `source` can still appear at install or load time, and `claude plugin list` shows a plugin that failed to load along with its error.